# True or false: URLs and names inside a workload authorization grant

Test your reading of the JWT that Anthropic sends to an OAuth authorization server for an agent in Claude Managed Agents. This workload authorization grant is a beta feature, available by request. Claude Tag's tokens use a different format and don't pass these checks.

**"`sub` is the name that the customer gave the agent."**
False. Anthropic sets `sub`, an agent identifier composed from the `tenant` and `agent_id` claims, as in `wimse://identity.anthropic.com/issuers/iss_abcdefghijklmnopqrstuv/agent/agent_011CYm1BLqPXpQRk5khsSXrs`. The agent's name is in `nickname`, which the customer sets, which is truncated to 64 characters and which might be absent.

**"`aud` lists the MCP server."**
False. The array's only member is the authorization server's issuer URL, copied exactly from that server's metadata, such as `["https://auth.example.com"]`.

**"`aud_tenant` is present in every grant."**
False. It is your identifier for the customer's account, and it appears only if the customer's credential includes one. The `scope` claim is conditional too: it carries the scope configured on that credential, if there is one. If you rely on `aud_tenant`, reject grants that lack it.

**"Key discovery begins at the URL in `iss`."**
True, with a precondition. `iss` is the customer issuer, the Anthropic URL that identifies the organization running the agents, and it must first match one that you stored. After that, read `/.well-known/openid-configuration` beneath it.

**"The discovery document can be used without further checks."**
False. Its `issuer` has to equal the customer issuer URL. The signing keys are then fetched from its `jwks_uri`.